**How do I list custom roles in Claude Enterprise? Python SDK.**

Call `GET /v1/organizations/rbac_roles` on the Admin API with an Enterprise Admin API key that has the `read:members` scope. The Python SDK method lives under `client.beta.organization`:

```python
client = anthropic.Anthropic()

roles = client.beta.organization.rbac_roles.list(limit=20)

for role in roles:
    print(f"{role.id}: {role.display_name}")
```

The JSON response puts the roles in a `data` array, next to the pagination fields `has_more` and `next_page`. Every entry is an `rbac_role` object carrying an `id`, a `display_name` (the role's name) and two timestamps, `created_at` and `updated_at`:

```json
{
  "data": [
    {
      "type": "rbac_role",
      "id": "rbac_role_01CdEfGhIjKlMnOpQrStUv",
      "display_name": "Engineering base",
      "created_at": "2026-03-18T10:01:42Z",
      "updated_at": "2026-05-02T08:55:09Z"
    }
  ],
  "has_more": false,
  "next_page": null
}
```

Claude Console organizations don't have access to this endpoint.